# Troubleshooting Claude Tag: missing channels and bundles that don't apply

These entries cover the **Channels** tab under **Claude's access** at `claude.ai/admin-settings/claude-tag`. A bundle grants Claude access in Slack, and a channel rule attaches a bundle to every channel whose name matches a pattern.

**I can't locate a channel in the list.**
Use the search field. It matches channel IDs as well as names, and a channel link copied from Slack can be pasted straight in. Searching for the workspace's name brings up that workspace's channels.

**My private channel doesn't appear, even under Channels Claude isn't in.**
That list holds only public channels that have no page yet. Add Claude to the private channel in Slack, and its page then appears on the **Channels** tab.

**The channel and its workspace both have bundles, but none takes effect.**
Check whether the channel is shared across workspaces in your Enterprise Grid. Bundles on such a channel, or on its workspace, don't apply.

**I added a rule, and Claude isn't in a channel that matches.**
The rule itself never adds Claude anywhere. Only auto-join patterns or an invite do that. The rule's pattern does double as an auto-join pattern, which makes Claude join matching public channels when they're created or renamed. For any other channel, invite Claude. After adding or changing a rule, test it with a new thread in a matching channel.

**A channel lost access after someone renamed it.**
Rules match on the channel's name and ignore its ID. Once renamed, the channel picks up bundles from rules that fit the new name and drops whatever came from rules fitting only the old one. The change takes full effect in new threads, so confirm it in a fresh thread.